Mei is a graduate student collecting web pages for a linguistics project with a threaded Python scraper. She has scattered guard code around her shared lists and wonders whether a container built for concurrent use could replace it.

Claude's review of a multi-threaded web scraper in the Claude Cookbook memory tool tutorial (May 22, 2025, model `claude-sonnet-4-6`) covers this as Option 2, thread-safe collections. Claude Sonnet 4.6 imports `Queue`, turns `self.results` and `self.failed_urls` into `Queue()` objects, adds items with `.put()` in place of `.append()`, and converts the results queue to a list when returning.

```python
from queue import Queue

# in __init__
self.results = Queue()
self.failed_urls = Queue()

# in scrape_urls, for each completed future
if "error" in result:
    self.failed_urls.put(result["url"])
else:
    self.results.put(result)

# after the executor block
return list(self.results.queue)
```

Of the review's three fixes, Claude ranks Option 3, collecting results in the main thread, as the best.